Building up a final message during a stream costs memory, and some programs have no use for that object. A Python process that handles each event as it comes can skip the cost by calling `client.messages.create(..., stream=True)` in the Anthropic Python SDK, which returns the events and nothing more. The trade-off is the loss of helpers: code that wants text accumulation or the assembled final message should call `client.messages.stream(...)`.